To handle every event of a streamed Claude response in order, a Rust program pulls events one at a time until none are left. With the Claude API Rust SDK, that loop has the header `while let Some(event) = stream.try_next().await?`. Each pass binds one event, an error leaves the loop through `?`, and the method doing the reading is `try_next()`.

```rust
let mut stream = client.messages().create_stream(params).accumulate().await?;
while let Some(event) = stream.try_next().await? {
    // handle one event here
}
```